# Architecture decision record: one sandbox for each session

**Status:** accepted. **Product:** Claude Managed Agents, self-hosted environment, with memory stores (beta).

## Context

Our support agents all attach a store named "User Preferences", and several sessions run at once. When a worker claims a work item, it downloads each attached store to the store's `mount_path` (Java and PHP: `mountPath`; C# and Go: `MountPath`). For this store that's `/mnt/memory/user-preferences/`, the directory a cloud session would also use. The session's system prompt describes it to the agent, which reaches it through its normal file tools.

The path is the same for every session that attaches the store. Two sessions therefore can't mount it on one filesystem at the same time.

## Decision

Every session gets its own filesystem by running in its own sandbox. We don't need a machine per session, since one host can run many sandboxes.

## Consequences

1. **The launcher forwards the secret.** Our code starts the worker, so it has to pass along the work item's `secret` (`Secret` in C# and Go). With memory support enabled, a work item that lacks it fails when the session has stores attached. The worker doesn't fall back to running without memory.
2. **The image needs a writable `/mnt/memory`.** No bind mount to the host is required, because the store keeps the lasting copy.
3. **Sessions see each other's changes late.** A preference saved in one running session reaches another only after both have synced, and no fixed delay can be promised. Application logic must not assume instant visibility.
4. **Freshness has a price.** Lowering `memory_sync_interval` on the `EnvironmentWorker` shortens the time that a session reads stale memories and increases the number of memory store requests.